**Q: A teammate told me MCP servers can never log to stdout, full stop. Ours is written in Go and served over HTTP. Do I need to strip out all the stdout logging?**

A: No, you can leave it in. Your teammate is describing a rule for STDIO-based Model Context Protocol (MCP) servers, where writing to standard output corrupts the JSON-RPC messages and breaks the server. In an HTTP-based MCP server written in Go, logging to standard output is fine because it doesn't interfere with HTTP responses. The deciding factor is the transport. If the same code ever runs as a STDIO-based server, the ban applies: `fmt.Println()` and `fmt.Printf()` must go, replaced by `log.Println()` (which defaults to stderr) or a logging library that writes to stderr or files.